Everything at Devon's publishing company runs on AWS infrastructure, and as its cloud engineer he wants examples of using Claude in that environment. The README of the Claude Cookbooks (GitHub repository anthropics/claude-cookbooks) points to two places under its Additional Resources heading. The first is Anthropic on AWS, the aws-samples/anthropic-on-aws repository at https://github.com/aws-samples/anthropic-on-aws, which has examples and solutions for using Claude on AWS infrastructure. The second is AWS Samples, at https://github.com/aws-samples/, a collection of code samples from AWS that can be adapted for use with Claude. The second comes with a caution: some samples may require modification to work optimally with Claude. Devon begins with Anthropic on AWS, and when he borrows from AWS Samples he allows time for changes.